**Q: How do I start the DSAR skill in privacy-legal?**

Run the slash command and follow it with the request email, or with a description of the request:

```
/privacy-legal:dsar-response
[paste the request email]
```

This invokes the dsar-response skill of the Privacy Counsel Plugin in Anthropic's anthropics/claude-for-legal repository. Its argument hint reads "[paste the request, or describe it]", so the original text is not strictly required.

The skill is meant for the moment a Data Subject Access Request (DSAR) comes in. It is also intended to be used when a user pastes an access, deletion, portability or correction request, or says something like "DSAR came in", "access request", "right to be forgotten" or "someone wants their data".